The `aeo-audit` skill belongs to Atlan's AEO Skills plugin in the Claude marketplace. It audits one page of the user's own site and covers three points: whether AI search can reach and read the page, whether the page answers its question, and what to improve. The skill is meant for requests such as an AEO (answer engine optimization), GEO (generative engine optimization) or AI SEO audit.